**Exercises with answers: authenticating the Anthropic Terraform provider**

All four exercises assume the beta `anthropics/anthropic` provider on the Claude API.

**1. A GitHub Actions job sets `ANTHROPIC_FEDERATION_RULE_ID` and the other federation variables instead of using a profile. Why is `terraform apply` expected to fail?**

The apply connects twice. By default on GitHub Actions the API takes a given identity token only once, so the variables fail there. A Workload Identity Federation profile, chosen with `ANTHROPIC_PROFILE`, saves the access token and uses it for the second connection.

**2. The job must also manage organization resources. What does its federation rule need?**

The rule needs the `org:admin` scope, and its target must be a service account whose `organization_role` is `admin`. Only the Claude Console can create a rule with that scope.

**3. Find the error, given that `admin` is an `org:admin` login.**

```hcl
provider "anthropic" {
  organization_id = var.organization_id
  profile         = "admin"
  workspace_id    = var.workspace_id
}
```

A block on an organization-level credential can't set `workspace_id`, so delete that line. The sole exception, available since provider 0.2.0, is an API key that is neither an Admin API key nor scoped to a workspace; it acts in the workspace that `workspace_id` names.

**4. Can one configuration hold an `anthropic_workspace_member` and an `anthropic_beta_agent`?**

Yes, provided the workspace already exists. Add a second block for the organization-level profile:

```hcl
provider "anthropic" {
  alias           = "admin"
  organization_id = var.organization_id
  profile         = "admin"
}
```

Then set `provider = anthropic.admin` on the workspace member and on every other organization resource and data source.